Looking at a freshly generated Python project for a bookshop's customer assistant, Nadia wonders which parts her team owns and which come from elsewhere.

A project scaffolded by `/scaffold-commerce-agent` (commerce-builder plugin, `anthropics/commerce-agents`) holds its backend, a `StorefrontBackend` or `MerchantBackend` subclass; its config, `ShoppingAgentConfig` or `MerchantAgentConfig`; a copy of the role's `skills/`; its own `evals/` and `tests/`; and a shell, the outer program such as a service or console. These sit in a directory named as an importable module. The prompt, tools, gates and executor are imported from the commerce-agents packages. The agent is constructed like this:

```python
ShoppingAgent(
    backend=...,
    skills_dir=...,
    config=...,
    client=...,
    memory_store=...,
)
```

`skills=` can stand in for `skills_dir=`, `MerchantAgent` takes the same arguments, and the memory store comes from `commerce-common/commerce_common/memory.py`.